**Decision guide: when to use the Zoom Video SDK transcription pattern on Linux**

This guide concerns the partner-built Zoom plugin for Claude, published in the `anthropics/knowledge-work-plugins` GitHub repository, and the Linux transcription example in the plugin's Video SDK skill.

**Is the goal a simple conversion of session speech into text?** If so, the example applies. It recommends its pattern for cases that need a simple speech-to-text pipeline built on captured session audio.

**Can raw audio be captured for each user?** The typical pattern begins by capturing raw audio per user, and the example qualifies that step with "if supported". A developer should confirm that support before designing around per-user audio.

**What happens to the audio next?** It is fed to ASR, or automatic speech recognition, which produces the text.

**Do the results need to be shown anywhere?** Posting them back is optional. When it is wanted, the example offers two routes: chat or an external UI.

**Is the Zoom product still undecided?** The plugin includes slash workflows, implemented as skills under `skills/`, that can help before implementation begins:

- `/start` takes a Zoom app idea and routes it to the right product and build path.
- `/setup-zoom-oauth` helps choose the auth model, scopes and redirect flow for a Zoom app.
- `/build-zoom-bot` covers bots, recorders and real-time meeting processors.

To use these workflows, the plugin's directory is installed as a local Claude plugin, with its manifest at `.claude-plugin/plugin.json`.